**Three places to change Respond automatically**

Claude Tag's **Respond automatically** behavior for a Slack channel can be changed in three places:

1. In Slack, ask Claude in the channel.
2. On the channel's Configure page: open the **Configure** link in the footer of any Claude reply in the channel, switch the **Respond automatically** toggle, and click **Save**.
3. For Owners and Claude Tag admins: go to **Organization settings > Claude Tag**, select the channel on the **Channels** tab, and switch **Respond automatically** on its **General** tab.

All three change the same setting, so a change made in one appears in the others.